A quality coach at a hotel booking desk wants an app that pulls up the call recordings attached to one particular customer interaction in Zoom Contact Center. Her developer planned to request the permission for viewing your own recording information and wonders whether that is enough.

According to the classic OAuth scope reference (`classic-scopes.md`) in the Zoom plugin for Claude, in the `anthropics/knowledge-work-plugins` repository, it is not. The scope `contact_center_recording:read` ("View your contact center recording information.") is associated with only two APIs: List queue recordings and List a user's recordings. The scope `contact_center_recording:read:admin` ("View all contact center recording information") covers those same two and adds List recordings and List engagement recordings. Since the coach's app needs List engagement recordings, the developer should request `contact_center_recording:read:admin`. An app that lists recordings only by queue or by user could use either scope.